Felix maintains two services with different tooling and used to restart Claude Code whenever he crossed from one to the other, assuming the second project's setup wouldn't load. Since v2.1.246, `/cd <path>` applies the new directory's project configuration as soon as the session moves.

That covers its project settings, including permission rules and hooks; its `.mcp.json` servers, subject to the same server approval as at startup; the local-scope MCP servers Felix registered there; the plugins its settings enable, apart from ones that need an install; and its skills and subagents.

Environment variables behave differently from a clean swap. The new directory's `env` values are applied on top of the environment variables from the previous directory's settings, and those earlier variables stay in effect. A variable set by Felix's first service therefore remains after the move.